Teams that want to take an ad, a series or a brand film from the initial brief to the final video can find a Claude-powered agent for that purpose on the Claude Marketplace. It appears among the agents and products on claude.com, where it is described as an AI video agent that handles both planning and production. That agent is OpenArt, and its page is https://claude.com/marketplace/agents-products/openart.